**Silent pauses, brief toasts, and dead sessions on attached clients**

Before August 7, 2026, a web or mobile client attached to Claude Code sat through compaction with no feedback, a failed connection showed an 8-second toast and nothing more, and a dead session could stay listed after compaction or `/resume` minted a new one. Claude Code 2.1.224 replaced these with visible compaction progress plus the post-compaction boundary, a lasting failure indicator offering details and a reconnect shortcut, and archiving of the stale server session. It also passed `/clear` resets on to attached clients. All of these changes belong to Remote Control.